**`user_actor` stops at the account**

`user_actor` is a Claude Platform sender type in Safety Cases API (beta) message reads, recorded for a personal key or a user's sign-in. Although it carries a `user_id` and an `email_address`, it identifies the account and doesn't establish who wrote the prompt. To reach the person behind a Safety Case's flagged message, look the message up in your own logs of message IDs.